**Every single request through my manually provisioned MCP tunnel returns 503. What should I check in the cloudflared service?**

Look for the `--url` flag. In the manual Docker Compose install of MCP tunnels on Claude Platform (research preview), no ingress rules are pushed, so `--url` is required: without it, cloudflared has no route for incoming requests and answers each one with a 503. Compare your service with these lines from the reference compose file:

```yaml
cloudflared:
  command: tunnel --no-autoupdate run --url http://localhost:8080
  environment:
    - TUNNEL_TOKEN
  network_mode: "service:mcp-proxy"
```

The `network_mode` line matters as well. It places cloudflared in the network namespace of the `mcp-proxy` container, which is why `localhost:8080` inside cloudflared reaches the proxy. `TUNNEL_TOKEN` is passed in from the host environment.